**Q:** I keep trying to write `AllowPackageManagers: true` directly on `BetaCloudConfigParams` for my Claude Managed Agents environment and Go won't compile it. Where do those network flags actually go?

**A:** They sit two levels deeper, and each value is wrapped with `anthropic.Bool`. In the Anthropic Go SDK, `anthropic.BetaCloudConfigParams` has a `Networking` field holding a union. Choose limited networking through the union's `OfLimited` variant, and put the flags on `anthropic.BetaLimitedNetworkParams`:

```go
OfCloud: &anthropic.BetaCloudConfigParams{
    Networking: anthropic.BetaCloudConfigParamsNetworkingUnion{
        OfLimited: &anthropic.BetaLimitedNetworkParams{
            AllowPackageManagers: anthropic.Bool(true),
            AllowMCPServers:      anthropic.Bool(true),
        },
    },
},
```

This configures a cloud environment with limited networking in which package managers and MCP servers are allowed. The `OfCloud` block goes inside `anthropic.BetaEnvironmentNewParamsConfigUnion`, the `Config` you pass to `client.Beta.Environments.New`.